**Displaying the repository's host, owner and name**

A Claude Code status line script that wants to print something like `anthropics/claude-code` doesn't need to parse the remote itself. Claude Code reads the `origin` remote and puts the pieces into the JSON on stdin as `workspace.repo.host`, `workspace.repo.owner` and `workspace.repo.name`. Expect slashes in the owner for a gitlab.com project nested in subgroups, where the whole namespace path appears, as in `"group/subgroup"`. With no git repository, or a repository lacking `origin`, these fields are left out.

```json
{
  "workspace": {
    "repo": { "host": "github.com", "owner": "anthropics", "name": "claude-code" }
  }
}
```